Bounce is the slack-gif-creator skill's concept for an object that falls and bounces in a Slack GIF. This Anthropic skill relies on `interpolate()`, an easing helper from `core.easing` that gives a value between a start and an end for a progress `t` from 0.0 to 1.0. The fall uses `easing='ease_in'` so that it accelerates, and the landing uses `easing='bounce_out'`. Gravity is applied by increasing the y velocity on each frame.

```python
from core.easing import interpolate

y = interpolate(start=0, end=400, t=t, easing='bounce_out')
```